`files-api-2025-04-14` is the older beta header of the Claude Files API, and sending it alters what comes back. Requests carrying the header get `expires_at`, a file's expiry time, only when the file has an expiry set. Without the header, `client.files` in the Anthropic Python SDK (0.124.0 or later) gives `expires_at` as `None` for a file that has no expiry:

```python
import anthropic
from pathlib import Path

client = anthropic.Anthropic()
kept = client.files.upload(file=Path("report.pdf"))
print(kept.expires_at)  # None
```